# Decision Guide: Which Fix Does Your Claude Prompt Need?

For getting a helpful answer from Claude, the Claude Help Center names four prompting principles: a simple and clear ask, as much context as possible, substeps for complex requests, and feedback to Claude. Use the table to match what you notice with the principle that addresses it.

| What you notice | Principle to apply |
|---|---|
| The prompt doesn't plainly say what you want | Explain the ask simply and clearly |
| The prompt leaves out background that you know | Include as much context as possible |
| The request is complex, with several parts | Break it down into substeps |
| Claude has answered, and the answer misses the mark | Give Claude feedback |

**When the request is complex.** Split it into substeps, the smaller pieces that make up the whole job. A student might start with "Help me prepare for my history exam." Broken down, the prompt asks Claude to summarize the three units pasted below it, then list the key dates in each unit, and finally write ten practice questions.

**When an answer already exists.** Feedback lets you continue from the reply that Claude gave, and there are three ways to provide it. If something needs to be added or changed, send follow-up instructions: "Include an answer key." If your meaning didn't come through, offer a clarification: "I meant short-answer questions, not multiple choice." If the response needs to be redone, ask Claude to rewrite it: "Rewrite the summary as one paragraph per unit."

Several rows can apply at once. The student's first prompt was both complex and short on background, so it called for substeps and for added context.